A welcome screen that greets a person by name and shows their email address needs three scopes from signing in with Claude (beta), not two. The name arrives in the ID token through `profile`, and the address arrives there through `email`. The ID token, which identifies the person who signed in, has to be requested as well, and both of those scopes depend on it. The scope that supplies it, and that `email` and `profile` each require, is `openid`.